**Q: What if a new MCP feature turns out to be broken and there's no safe fix before release day? Does the whole spec get delayed?**

It is not delayed. When a defect in the Model Context Protocol specification cannot be fixed safely before the release, the affected feature can be removed from that release, together with the changes that depend on it. The rest of the specification is released on schedule.

Removal goes through the same procedure and vote as a critical fix after hard freeze. The primary release manager coordinates it through a regular pull request and opens a recorded vote of all eligible Core Maintainers, and more than half of the Core Maintainers must approve.